One terminal window for everything is how a developer of a fantasy-football lineup advisor likes to work. He exports the variables that aim the `ant` CLI at his self-hosted Claude Managed Agents server, then plans to run `docker compose up` in the same window.

That shortcut breaks the Compose development stack. The `ant` terminal has `ANTHROPIC_BASE_URL` set to `http://127.0.0.1:8400` and `ANTHROPIC_API_KEY` set to the server API key. When `docker compose up` runs there, Compose passes both variables to the server, and the server calls itself instead of the Claude API. The readiness check can then stay `degraded`, or every turn fails.

He needs two terminals in the `compose` directory: the first for `docker compose`, without those exports, and the second for `ant`. If the mistake has already happened, running `docker compose up -d` again in the first terminal fixes it.